**Q: As a senior engineer, I've always seen language migrations as career suicide. Does Anthropic think AI agents change that?**

Anthropic argues that they do. Its July 16, 2026 guide to code migrations with Claude Code acknowledges the career risk these former mega-projects carried for software engineers. A team could maintain two parallel codebases for quarters or years, and if the result reached only 90% parity with the original, it had a bigger headache than when it started. With AI agents doing the port, the guide says, "the worst case scenario is you delete the branch and try again." The guide adds that a justifiable business case is still required.